**What a label, or its absence, tells a policy**

With file checks (beta) on, Inference hooks in Claude Enterprise report the Microsoft Purview sensitivity labels of an upload in the file frame's `sensitivity_labels` object. The report is there whether or not `content` holds the file, so an AI security server can judge uploads from labels alone. When `content.type` is `not_sent`, it decides from the rest of the frame by its own policy. Such a policy depends on reading the report narrowly.

A present label is a statement the file makes about itself. It is only text inside the file, and whoever can edit the file can change it or take it out. A rule that denies one label stops a document that still carries it, but not a copy from which the label was stripped.

An absent label has more than one form. `found` with an empty `labels` list means that Anthropic found no label, which is consistent with a file that never had one and with a file whose label was removed. `not_applicable` means that Anthropic doesn't read labels from that kind of file, images and text files for instance. When labels are present, `found` lists at most 16, in no set order, so a rule should examine every entry and not just the first.

Two reasons under `unreadable` are narrower than they sound. `encrypted` marks an encrypted or rights-protected file, yet not every such file produces it, so it can't serve as a complete detector of protected files. `legacy_binary` appears only when a file in an older binary Office format yields no readable label. An old file with a readable label is reported as `found`, so this reason can't be used to catch all old formats.